**Q: Where do agentic workflows fit next to centralized and decentralized multi-agent systems?**

Anthropic's "Building Effective AI Agents" guide places agentic workflows in a supporting role for both kinds of architecture. A centralized system has a supervisor agent delegating to specialists, and a decentralized one has agents collaborating as peers. An agentic workflow, as the guide describes it, supplies structured orchestration for multi-step processes. It defines the sequence in which agents execute tasks and the conditions under which they do so, across distributed environments. The workflow is therefore about order and conditions, and it can sit underneath either coordination style.